Two Claude API requests that combine 1-hour and 5-minute cache breakpoints can be billed in opposite ways. One misses at all of its breakpoints and pays only cache writes for the cached prefix, with no cache reads. The other misses at its 1-hour breakpoint, hits at the final 5-minute breakpoint after it, and pays cache reads for the whole prefix. In prompt caching terms, the first has `A` (last hit) at zero, and the second has `A`, `B` (last 1-hour block after `A`) and `C` (last block) equal. A `B` or `C` above `A` always signals a miss.